**Code review: Project report for a parent organization**

This change calls the Claude API's beta endpoint for token usage with a parent organization's API key:

```
GET /v1/organizations/analytics/usage?starting_at=2026-03-01T00:00:00Z&ending_at=2026-03-08T00:00:00Z&time_bucket_width=1h&group_by[]=organization_id&group_by[]=claude_project_id&rbac_group_ids[]=rbac_group_...
```

**Mixed grouping.** Combining `claude_project_id` (or a Project tag) with any other dimension isn't open to a parent organization's key. Other keys may do it only with daily buckets or none, an `ending_at`, and a range of 3 days or less.

**Bucket width.** A parent key can group by `claude_project_id` only daily or unbucketed, and never by a Project tag. For other keys grouping solely by Project, Project tags or both, "1h" caps the range at 3 days and "1m" at 6 hours.

**RBAC filter.** Project grouping works with neither `rbac_group_ids[]` nor `group_by[]=rbac_group_id`.

Please split it in two:

```
GET /v1/organizations/analytics/usage?starting_at=2026-03-01T00:00:00Z&ending_at=2026-03-08T00:00:00Z&time_bucket_width=1d&group_by[]=organization_id

GET /v1/organizations/analytics/usage?starting_at=2026-03-01T00:00:00Z&ending_at=2026-03-04T00:00:00Z&time_bucket_width=1d&group_by[]=claude_project_id
```

The first request fills `group.organization_id` with the UUID of the child organization that the usage belongs to. That field is null unless it is in `group_by[]`, so the second request's rows won't carry it. Children with HIPAA readiness enabled are left out of a parent's report.

The second returns claude.ai Project IDs such as `claude_proj_...` or `chan_...`, never names. Handle the 400 that grouping or filtering by `claude_project_id` gets where the organization can't use it; the dimension is for Claude Enterprise organizations only.

**Credentials and headers.** The key needs the `read:analytics` scope or must be an Admin API key. Model `anthropic-beta` as an array of beta values and `anthropic-version` as an optional string.